**Q: Our MCP server returns numbers pulled from company filings, and analysts want to know where each one came from. Is anyone in the MCP community discussing that?**

Yes. It falls under data lineage and citation, a topic of the Financial Services Interest Group (FSIG) in the Model Context Protocol (MCP) community. The group's illustrative question for this topic closely matches your case: can a reader trace a reported figure to the filing and reporting period it came from? The topic covers how clients can trace financial data returned through MCP to its source and preserve citations when presenting it. The question is an example for discussion and is not a predefined deliverable. You can raise your use case in the `#financial-services-ig` channel on the MCP Contributors Discord, which is open to anyone.